# Decision guide: which page to show during connector sign-up

A connector that supports signing in with Claude (beta) receives an authorization request from Claude and saves it. These questions settle what the person sees next. For the first three, stop at the earliest yes.

**Is the person logged in to your product?** Go to the permission screen, where they allow the client to access their account. You may instead handle them as logged out.

**Does the request have `idp_hint=claude`?** Claude adds it when the person chooses **Continue with Claude**. Either send your sign-in request immediately, redirecting to Claude's approval page, or show your own Continue with Claude page if you want your site seen first. That optional page has one button with an allowed phrase and identifies your product by name, since people can arrive through a plugin (connectors and tools bundled together) from another publisher.

**Neither?** Show your login page. Its Claude button starts your sign-in request, and other login methods continue to the permission screen.

**Does the submitted permission form match the session?** The form should hold the ID of the account it displayed, because a trick such as an emailed sign-in link can log a browser in to the wrong account. Proceed only when the ID equals the account logged in to this browser's session. On a mismatch, choose between the login page and a fresh screen for the logged-in account.

Two things hold on every path. The allow button is a `POST` form covered by cross-site request forgery (CSRF) protection with a token tied to the session, on a screen that other sites can't frame. And each page needs checking at small sizes, because it might open on a phone or in a small window.